**Xero in the report-builder skill**

Xero is mapped to three tools in the report-builder skill of Anthropic's Small Business plugin:

```
get_profit_and_loss
get_aged_receivables
get_bills
```

The first gives revenue, expenses and net income by period. The second gives accounts receivable (AR) aging and follows the same aging-constraint rules as QuickBooks, meaning the call must be narrowed, for example by a top-N cap or an overdue threshold. The third gives accounts payable (AP). Xero's organisation record holds the base currency and financial year, so period references resolve against the business's year end.